A Console Admin API key manages the Claude Console organization it was created in and has no scopes to choose. The APIs it can call include the Admin API (members, invites, workspaces and Developer API keys), the Usage and Cost Analytics API, and the legacy Usage and Cost API. It also works with the Rate Limits API to read organization rate limits and set workspace limits, the Claude Code Analytics API for Claude Code productivity, and the Compliance API Activity Feed for organization-wide activity events. Reading the feed requires that the Compliance API was enabled before key creation.